**Q: Since auto mode in Claude Code checks actions for me, doesn't it count as a sandbox already?**

It doesn't. Auto mode replaces the permission prompt with a classifier that reviews actions. That classifier is a per-action control, not an isolation boundary, which is what restricts the access a command has once it runs.

For unattended auto mode runs, an isolation boundary still adds defense in depth, though it is not required the way it is for `--dangerously-skip-permissions`. If you add one, start with the preconfigured dev container, any container or VM, or the sandbox runtime. The sandboxed Bash tool on its own constrains only shell commands, so it is not sufficient for fully unattended runs in auto mode.